**Short version, please: the minimal Java for one Claude Managed Agents turn where I watch output arrive as it happens.**

Open the session's server-sent events (SSE) stream in try-with-resources, then send the user message from inside that block. Both calls sit under `client.beta()` in the Anthropic Java SDK, and `session` is a session you already created.

```java
try (var stream = client.beta().sessions().events().streamStreaming(session.id())) {
    client.beta().sessions().events().send(session.id(), EventSendParams.builder()
        .addEvent(BetaManagedAgentsUserMessageEventParams.builder()
            .addTextContent("Summarize the repo README")
            .build())
        .build());

    for (var event : stream) { // needs Java SDK 3.3.0+
        // handle each event
    }
}
```

Keep those two calls in that order. The stream carries only events that occur after it opens, so if `send(...)` runs first, whatever the agent emits before `streamStreaming(...)` connects is not delivered on that stream.